A museum's exhibit writer wants AI-drafted wall labels checked by a second agent before she reads them, with flawed drafts sent back for repair. That arrangement is the generator-verifier pattern, described in Anthropic's April 2026 article on multi-agent coordination patterns. One agent, the generator, receives the task and produces an initial output. It passes that output to a second agent, the verifier, which checks whether the required criteria are met. The verifier then either accepts the output as complete or rejects it with feedback. Rejection routes the feedback back to the generator, which uses it to produce a revised attempt. The loop ends in one of two ways: the verifier accepts the output, or the maximum number of iterations is reached. For the labels, the writer must define both the criteria and that iteration limit.